**How a growing team gets more seats on a Claude Team plan**

More Standard or Premium seats on a Claude Team plan mean an immediate charge, prorated according to the billing cycle, and only an Owner or Primary Owner can place the order. That person opens Organization and access in Organization settings and chooses "Manage" beneath "Total seats," which opens the "Seat breakdown" modal. There, "Add or change seats" shows a "+" beside each seat type. After adding seats, they click "Next" to review, tick the confirmation box, and finish with "Confirm & purchase."